**Will contextual retrieval improve every RAG pipeline?**

*I added Claude-generated context to my chunks on a short, simple document and the results barely changed. Did I do something wrong?*

Not necessarily. Contextual retrieval, where Claude adds a situating snippet to each chunk before it is indexed, may not produce dramatic improvements on simple documents. Its value rises with the complexity of the material. The more a document relies on intricate cross-references and dependencies between sections, the more useful the added context becomes. A report spanning ten research domains, where the same incident ID appears in both a software engineering section and a cybersecurity analysis section, is the kind of document in which those links exist for the generated context to record.